Aisha's travel-planning app lets Claude check the local time for several cities at once. Claude asks for the tool three times in one reply, her Python code gets three answers, and she wonders how Claude will know which answer belongs to which request. She starts numbering them in the text.

The Claude API links them by ID instead. Every tool use block, which is one request from Claude to run a tool, has an `id`, and every such block must be answered by a tool result block whose `tool_use_id` carries that same value:

```python
tool_result_block = {
    "type": "tool_result",
    "tool_use_id": tool_request.id,
    "content": json.dumps(tool_output),
    "is_error": False
}
```

`tool_request` is the tool use block being answered and `tool_output` is what her function returned. Three requests need three result blocks, each with its matching ID.